Text written beside a tool call comes back from the 5.5 models as a thinking block, and no host displays it, says the commerce-ui-tools skill in anthropics/commerce-agents. The reply's text therefore occupies the final round of the turn, a round with no tool call. An earlier model puts its text before the components, and the turn finishes on a round of clean components accompanied by `present_suggestions`. The names behind that ending are `close_on_presentation` and `round_closes_turn` (`commerce_common/turn.py`); on the Agent SDK runtimes it is the `PostToolBatch` hook `close_on_presentation_hook` in `commerce_common/agent_sdk.py`.